**A 200 in `"error"` mode despite a rewritten message**

With `prefix_mismatch_behavior` at `"error"`, a developer expects the Claude API to reject edits to history that precedes a `thinking` block. One request can slip past: the one that also downgrades to a model unable to read those blocks, such as Claude Haiku 5.5 receiving Claude Fable 5.1 reasoning. The API first decides whether the model can read each block, drops those it cannot, and never examines their prefix. The downgrade thus conceals the edit for one request, and the sole report is `model_binding_mismatch`.